SESSION_CONNECTING_IN_PROGRESS and SESSION_CANCELING_IN_PROGRESS are two session errors of the Zoom Cobrowse SDK, Zoom's toolkit for collaborative browsing on the web. According to the zoom-cobrowse-sdk skill, found in the partner-built Zoom plugin in the anthropics/knowledge-work-plugins repository, the first carries the code 1002 and the second carries the code 1017. Each has its own entry in the skill's `troubleshooting/error-codes.md` guide.